**The middle tier of context size in Claude chat**

Half a million tokens is the middle of three context window sizes that paid subscribers meet when chatting with Claude, sitting between 200K and 1M. The context window caps how much content a model can take in. On Pro, Max, Ultra, Team and Enterprise plans, a 500K token chat window comes with five models: Claude Sonnet 4.6, the Opus versions Claude Opus 4.6, Claude Opus 4.7 and Claude Opus 4.8, and Claude Fable 5.